**Who are Inference hooks and the Compliance API meant for? I keep seeing them mentioned together.**

They share an audience: security, legal, and compliance teams at Claude Enterprise organizations. Inference hooks route governed prompts (the inference requests behind a user's conversation or session) to an AI security server, an HTTPS service that your organization or its security vendor operates, for an allow or deny verdict. The Compliance API retrieves records such as chats and activity for audit and export. The two come up together because the same teams use one to block requests and the other to review what occurred. If you only have API access through a Claude Platform organization, Inference hooks are out of scope for you.